**A size setting that carries over between cloud sessions**

A size chosen in one cloud session of Claude Code on the web started carrying over to later ones, as reported on December 10, 2026, with version 2.1.345. Two limits applied: it held for most later sessions, not all, and only on the same model. Terminal and VS Code users needed at least v2.1.340. The size in question is the one set with `/autocompact`.